**Why the 4-byte key selector stays the same across transparency log origins**

Developers who know the base C2SP signed-note format may expect a key ID that depends on the signer's name, as it does for Ed25519 keys. The beta Access Transparency transparency log in Anthropic's Compliance API follows the ECDSA note-verifier rule instead: hash the DER `SubjectPublicKeyInfo` with SHA-256 and keep the leading 4 bytes. The origin string plays no part in the result. For example, the `fingerprint` that begins `1dff5fe420d4` yields `1dff5fe4`. This value only picks the key for a signature line and should not be treated as the key's identity. Its field name is `key_hash`.